**Q: Our admin disconnected our Slack workspace from Claude Tag, but I could still DM Claude afterward. Is that a bug? Will it last?**

That's expected, and it's temporary. If you've connected a Claude account, your one-to-one direct messages with Claude in Slack run on your own account rather than through the workspace pairing, so they survive the moment of disconnection.

Disconnecting also starts a background deletion of the workspace's Claude data, which includes the link between your Slack and Claude accounts. When that link is removed, your direct messages stop working. To get them back, reconnect your Claude account afterward. Direct messages then work again for as long as the Claude app remains installed in Slack.